**Operator briefing: what the claude-cookbooks research-agent container does and what it leaves to you**

*Subject:* the agent image in the hosting example of Anthropic's claude-cookbooks repository.

*Background.* The example runs on local Docker, Modal and Kubernetes with an identical agent, container image and HTTP interface. What varies is the operational machinery that surrounds the container. A single interface contract binds all three tiers, and it is what the Kubernetes gateway routes against.

*What the container provides.* It serves HTTP on port 8000. A `GET /health` request returns 200 with `{"status": "ok"}`, which orchestration can use as a liveness check. Defaults exist for two optional settings: `MODEL` falls back to `claude-sonnet-5-5`, and `CLAUDE_CONFIG_DIR` falls back to `/data`.

*What the operator provides.*

- **Credentials.** The environment variable `ANTHROPIC_API_KEY` is required.
- **Persistence.** The directory named by `CLAUDE_CONFIG_DIR` should be mounted for persistence.
- **Authentication.** None is active by default. The README states that the server must be placed behind a gateway or proxy that authenticates callers and passes along only the session_ids owned by the authenticated caller. Port 8000 is not to be exposed to the internet directly. Where no gateway exists, `AGENT_AUTH_TOKEN` is the minimal stand-in, though it does not scope session_ids to callers.
- **Shutdown.** The server never terminates itself. Idle containers remain until the orchestrator, the system managing the containers, kills them.